Tomás maintains a reporting script for a school district. He asked Claude to explain its reasoning along with each database query, and now the script fails because it sends the whole reply, explanation included, to SQLite.

The Claude Cookbook guide "Text to SQL with Claude" (published September 23, 2024) handles this by splitting the response on XML tags. Its prompt asks for reasoning inside `<thought_process>` tags and the query inside `<sql>` tags, and Python string splitting pulls out each part:

```python
result = generate_sql(prompt)
thought_process = result.split("<thought_process>")[1].split("</thought_process>")[0].strip()
sql = result.split("<sql>")[1].split("</sql>")[0].strip()
query_result = run_sql(sql)
```

Here `generate_sql` is the guide's helper that returns Claude's response to a prompt, and `run_sql` is its helper that executes a query. Only the extracted `sql` string is executed. Tomás can print `thought_process` separately when he wants to read the reasoning.